**How to tell that Code Mode is active**

Near the top of a Claude Code session, the following line tells you that Claude will make its tool calls through JavaScript that it writes:

```text
Code Mode (experimental) is on · this session can be resumed only with Code Mode on
```

The second half is a warning: resuming this session later requires the feature to be enabled. Setting `CLAUDE_CODE_EXPERIMENTAL_CODE_MODE` to `1` isn't the only step the first time. Ahead of your first session with this experimental feature, Claude Code shows a confirmation prompt, and the answer to pick is **Yes, turn on Code Mode**.